Three kinds of detail deserve the first spot-check when a privacy gap analysis cites from training knowledge with no research connector behind it: the effective dates of new state laws, the dates enforcement begins, and pinpoint references to articles or sections. They are described as "the highest-fabrication items in privacy gap analyses" by the reg-gap-analysis skill, which Anthropic publishes in the privacy-legal plugin of its claude-for-legal GitHub repository.